**`CMA_SANDBOX_WORKSPACE_KEEP=0` before sandboxes start**

```
CMA_SANDBOX_WORKSPACE_KEEP=0
```

This line goes into the `.env` of the release you're starting after a self-hosted Claude Managed Agents database restore, even if the file never had it. The matching setting in each sandbox values file on Kubernetes is `dispatcher.retentionDays`, also set to `0`. Skip this and idle sessions can lose `/workspace` at the start. Write down your usual value first, if you set one. An exported `CMA_SANDBOX_WORKSPACE_KEEP` overrides `.env`: note that value instead and unset it in the terminal where you started the server.